**Q: What format does the 8D redaction come back in with Claude for Manufacturing?**

As a reviewable diff. The plugin's root-cause-capa skill tells Claude to show every change between the internal 8D (the corrective-action report) and the customer version side by side, with its reason, instead of returning a filtered output. The table has four columns:

| Location | Internal | Customer version | Why |
|---|---|---|---|
| D2 | "480 parts, $18,400 at standard cost" | "480 parts" | Cost |

The skill's rule is "Never a silent filter." A redaction that happens invisibly is one that nobody has checked, and the document is going to a customer under a contractual format.